**Q: I already signed in to my MCP server through the web Inspector on my laptop this morning. It feels silly to log in again from the command line. Can the CLI borrow that login?**

Yes. Pass `--use-stored-auth` to the MCP Inspector CLI and it reuses the token that the web Inspector already obtained on the same machine. If a refresh token is stored, the CLI refreshes the token first. The lookup is done by URL, so the flag requires `--server-url`:

```bash
mcp-inspector --cli --server-url https://api.example.com/mcp --transport http \
  --use-stored-auth --method tools/list
```

One limit applies: `--use-stored-auth` injects a plain bearer token, so the CLI refuses it together with `--dpop`.